"Webhook verification failure" is an entry in the fallback matrix, the failure-handling table of the Zoom plugin's distributed meeting architecture in anthropics/knowledge-work-plugins. The primary response is to reject the incoming request with HTTP `401`. The fallback is to alert the security pipeline. In the architecture's topology, signature verification and URL validation happen at webhook ingress, before events enter the queue.